`external_key_id` is the only path parameter of the Validate External Key endpoint in the Claude API's beta organization API. It is a string that holds the ID of the External Key whose config should be validated against the customer's KMS, and its maximum length is 2048. The value goes in the URL between `external_keys/` and `/validate`:

```
POST /v1/organizations/external_keys/{external_key_id}/validate
```